**Decision guide: what is your relationship to a Claude Code mod's noun?**

Claude Code mods are plugins whose hooks receive the engine object `$`. A named member of `$`, such as `$.telemetry`, is called a noun, and mods can add nouns during the `engine.create` fold. The work you owe depends on which of these positions you are in.

**Are you adding a noun to `$`?** Then your mod owns its types, and they belong in a single file, your mod's `types/index.d.ts`. Write it as a declaration file without imports. Export each type that the noun is made of under a name derived from the noun, and declare the noun on `EngineInterface` in `claude-code`. This file is the noun contract that others will read.

**Are you testing a mod that calls someone else's noun?** Then the noun has to exist in the test, so seat a provider: an inline plugin that adds the noun in its `engine.create` hook. Leaving it out makes the `$` build refuse the hook, and the refusal names the noun that has no provider.

**Is your plugin outside the anthropics/claude-code repository?** Then name the mod in the `dependencies` of your `plugin.json`. In response the engine places that mod's contract in your plugin's `.claude-plugin/types`, next to `claude-code/`.

The three positions use three different places: owners write `types/index.d.ts`, testers supply an inline plugin, and outside plugins edit `plugin.json`.